`claudeInChromeDefaultEnabled`, the Claude Code key in `~/.claude.json` that starts interactive CLI sessions with Chrome integration on, reaches some Remote Control sessions as well. If you run `claude remote-control`, a session that the command starts for one of your project threads follows the key. There is one exception: in `bypassPermissions` mode, such a session doesn't follow it.